Plugin marketplaces in a Claude Enterprise organization are created, connected to repositories, and deleted in claude.ai. The Plugins API does none of those three things. Its marketplace endpoints instead find a marketplace's ID, look a marketplace up, set the default installation setting for its plugins, and check marketplace content ahead of a connection.